A count above 10 within a single minute is the threshold at which one example Claude Code hook starts refusing commands. It tracks frequency in the file `/tmp/hook-rate-$$`, which holds a minute stamp from `date +%Y%m%d%H%M` and a counter; a new minute sets the counter back to 1. When the stamp still matches and the limit is passed, this branch runs:

```bash
if [ "$count" -gt 10 ]; then
  echo '{"decision": "deny", "reason": "Rate limit exceeded"}' >&2
  exit 2
fi
```

The script is the rate limiting example in `references/advanced.md` of plugin-dev's hook-development skill.